Users who feel different waits need different configurations, even when the starting agent and the available levers are identical. Anthropic's latency cookbook for the Claude API showed this on November 2, 2026 with a phone line, measured by how soon its first token appears, and a chat agent, measured by how long the entire task takes. The two landed on different agent loops, which supports the finding that no single setup is fastest everywhere. What they shared was the model setting: Opus 5.5, low effort, fast mode.